**Q: I recall that Jack Hutton expects human agents to keep the hard, expert work while generative AI takes on more self-service. Did I get that right?**

You did. Jack Hutton, Principal Product Manager for Amazon Q in Connect, made that prediction in Anthropic's case study on the Claude-powered customer service assistant from Amazon Connect. He said: "Businesses will use generative AI, Q included, to tackle ambiguous and highly-fluid self-service use cases. This enables human agents to focus on complex issues that require expertise, enhancing customer satisfaction and employee development." The statement is his forecast of what businesses will do, and it covers generative AI broadly, with Q named as one example. The two benefits he expects are customer satisfaction and employee development.